# Disk use is climbing after a rollback: can idle cleanup come back yet?

Growing disk use after a rollback of self-hosted Claude Managed Agents has a plain cause. The rollback turns off idle cleanup, the feature that deletes a session's `/workspace` files after a set idle time, so idle sessions hold on to their files. Watching disk space is part of the job until cleanup returns. The steps here assume Kubernetes.

Turning cleanup back on has to wait while either of these is true:

* The deployment runs 0.17.x or earlier. Cleanup stays off until you upgrade again.
* You restored a database backup, and your usual idle limit hasn't yet passed since the restore. With a 7-day limit and a restore five days ago, two days remain.

When both are false, expect deletions to start quickly. The days without cleanup were counted as idle time. Take a session that had been idle for 3 days when cleanup was turned off and has gone untouched for 8 more. It is now 11 days idle, beyond a 7-day limit, and it can lose its `/workspace` files within minutes of the limit being applied. The same goes for every other session past the limit, so make your copies first.

With the copies made, set `dispatcher.retentionDays` in the running release's sandbox values files to the values recorded before the rollback. Apply them with the sandbox chart from the running release's archive, repeating the command for each environment with its own Helm release name, namespace, and values file:

```bash
helm upgrade cma kubernetes/chart --namespace cma -f cma-values.yaml --wait
```